**Claude Code: "Your account is on hold"**

`Your account is on hold and can't use Claude Code` and `Your account is on hold and can't sign in to Claude Code` are two Claude Code authentication errors about an account hold. Each one ends with `View details or appeal: https://claude.ai/restricted`. That address is where the user can read the details of the hold or submit an appeal. The first wording says that use of Claude Code is blocked, and the second says that signing in is blocked.